**Your tools already run on a remote MCP server**

When a team's ticket tools sit behind a remote MCP endpoint and a Go service should let Claude call them, the request must answer two questions: where the server is, and which toolset refers to it. The first answer goes in `MCPServers` as a URL plus a name. The second is a `BetaMCPToolsetParam` in `Tools` that repeats the name. A toolset with no server entry is incomplete, and so is a server entry with no toolset. This pairing, sent through `client.Beta.Messages.New`, is the Claude API's MCP connector, a beta feature.

```go
MCPServers: []anthropic.BetaRequestMCPServerURLDefinitionParam{
    {URL: "https://mcp.example.com/mcp", Name: "tickets"},
},
Tools: []anthropic.BetaToolUnionParam{
    {OfMCPToolset: &anthropic.BetaMCPToolsetParam{MCPServerName: "tickets"}},
},
```